**Post-incident review: a PHP service that fetched a token for every call**

*What happened.* A PHP service calling Claude Models on Google Cloud (Anthropic managed) requested a fresh Google access token from the team's internal token service before each message it sent. The authors had expected the SDK client to reuse tokens.

*Cause.* The service passed a function as `tokenProvider`, the PHP name for the token provider option (`token_provider` in Python, `bearerTokenProvider` in TypeScript, `.bearerTokenSupplier()` in Java). The client asks this function for a token on every request. Caching and refreshing belong to whoever writes the function, and this one did neither.

*Why the assumption seemed safe.* The code was ported from Go, where the behavior differs. The Go client's `TokenSource` option takes an `oauth2.TokenSource`, and the client caches the token until it expires.

*A fix that had no effect.* An engineer added a Google credentials object through `googleCredentials` (`credentials` in Python, `googleAuth` in TypeScript, `google_credentials` in Ruby) and left `tokenProvider` in place. The client checks for a token provider first, a credentials object second and Application Default Credentials (ADC) third, and it stops at the first match. The new object was never used.

*Remedies considered.*

1. Keep `tokenProvider`, and add caching and refresh logic inside the function.
2. Remove `tokenProvider` so that `googleCredentials` takes effect.
3. Remove both and let ADC supply the token.

The team chose the first for PHP. The second remedy couldn't have been mirrored in the Go service, because the Go SDK offers no way to pass a credentials object.